Up to a dozen ancillary parts, including resistors, capacitors and inductors, might be needed before a typical chip is operational. Finding out which ones means relying on hundreds of pages of documentation, and well-structured guidance on wiring the parts can be sparse. In "Making Claude a better electrical engineer," written with Diode Computers, Anthropic calls this work an important task for electrical engineers and names it: building reference designs.